**What keeps billing small while an app is being tested**

Each person who links an organization to a Linked billing app that isn't live has to choose a monthly amount, finds $50 USD already entered, and may keep that figure or go lower but never higher. This applies under the **Testing**, **In review**, and **Not approved** statuses in the Claude Platform OAuth beta. The amount restricts what the app can bill that customer in a month. It is the customer's spend cap, which appears on the approval page as a monthly spend limit.